An assistant turn whose `tool_use` block still awaits its `tool_result` should keep its thinking when the history is sent back to the Claude API. Under preserved thinking, a client may otherwise leave thinking blocks out from the start of the history, from the end, or altogether. A turn with a pending tool call is the case to exclude from that trimming.